Team leads at a travel agency's call center asked for two things in their coaching app: a way to tell who hasn't opened their Claude course from who dropped it, and each agent's quiz results.

The first request fits the `status.type` field of a Claude Academy enrollment, read through the Admin API. Apart from `completed`, the statuses are:

| `status.type` | Meaning |
| --- | --- |
| `enrolled` | No lesson started and no quiz taken on Claude Academy |
| `in_progress` | A lesson started or a quiz taken |
| `withdrawn` | The member withdrew from the course |

The second request can't be met from this data. Enrollments leave out scores, quiz attempts, time spent and progress through lessons. Since Anthropic can add statuses, the app also needs a fallback that shows an unrecognized value as not completed.